To set up a practice profile that covers only the work a corporate lawyer actually does, the corporate-legal plugin in Anthropic's claude-for-legal repository on GitHub begins by finding out which areas are in play. The choices are M&A, Board & Secretary, Public Company and Entity Management. Each area that applies becomes an active module with its own targeted questions, and sections for the other areas are left out of the plugin config. The skill that handles this is called cold-start-interview, invoked as `/corporate-legal:cold-start-interview`.